Firmware engineers want a helper that answers register questions from a microcontroller's 900-page reference manual, full of small print and complex tables. The developer tries sending the whole file with each question, and the requests fail.

Two best practices for PDFs on the Claude API apply. The first is splitting a large PDF into chunks when needed. A request allows at most 600 pages, or 100 when its context window is under 1M tokens. Dense documents can fill the context window before the page limit, and large PDFs can fail early even through the Files API. Chapters on timers, interrupts and serial ports make natural chunks.

The second is enabling prompt caching for repeated analysis. A chapter that gets many questions carries `"cache_control": {"type": "ephemeral"}` on its `document` block, beside `source`, which improves performance on repeated queries.